When a Managed Agents deployment needs to be paused, the Anthropic Rust SDK sends `POST /v1/deployments/{deployment_id}/pause` through `pause(DeploymentPauseParams)`. Lifting the pause is `POST /v1/deployments/{deployment_id}/unpause`, sent by `unpause(DeploymentUnpauseParams)`. Archiving is `POST /v1/deployments/{deployment_id}/archive`, sent by `archive(DeploymentArchiveParams)`. The awaited result has the same type in every case, `BetaManagedAgentsDeployment`. The beta accessor that carries these three state changes is `client.beta().deployments()`.

```rust
// params: DeploymentUnpauseParams
client.beta().deployments().unpause(params).await // BetaManagedAgentsDeployment
```